`attachments` (plural) and `attachment` (singular) are different fields in hillclimb state schema v2, which defines `state.json` for the claude-api skill's eval reports. The plural one belongs to `Example`, an eval row, and is an `Attachment[]` of input artifacts rendered above the first user turn in the transcript view. The singular one belongs to `RepResult`, one repetition's record, and is a plain string: the relative path to that repetition's output screenshot.

```ts
attachments?: Attachment[],   // on Example
attachment?: string,          // on RepResult
```